**Turning interviews, surveys, and tickets into findings**

Raw research such as interview notes, survey data, and support tickets can be converted into themes, personas, and opportunity areas backed by evidence. Anthropic's Product Management plugin does this through its `/synthesize-research` command. In the plugin's sample workflow, the user is told that notes may be pasted in, files may be uploaded, or material may be pulled from connected sources, and then pastes 8 interview transcripts.